A network engineer at a manufacturing firm is told that trace deliveries failed because of a bad address, and he can't tell whether the hostname has a typo or leads somewhere unreachable from the public internet.

He is reading `delivery_health.traces.last_error` on `anthropic_beta_telemetry_destination`, the OpenTelemetry destination resource of the Anthropic Terraform provider (public beta). It describes the most recent failed delivery. Example messages are `temporary DNS failure`, `TLS failure`, `timeout`, `connection failure`, `invalid address`, `HTTP error (status 503)` and `redirect (status 301)`.

The message is `invalid address` both for a hostname that doesn't exist and for an address that isn't publicly routable, so he checks both causes. The message never contains the endpoint's response body, a header value, a network address or TLS details. Anthropic's OpenTelemetry export guide gives the likely cause of each error.